So that a technician can check what was really done on earlier repairs, each proposed cause of a machine failure should point to specific past work orders; a cause that points to none gets marked as a guess. The ranked list also gives, per cause, its supporting evidence, the fix expected, and whichever test separates it from the rival causes most cheaply and quickly. These are the ranking rules Claude follows in the `breakdown-to-next-report` skill of Anthropic's Claude for Manufacturing plugin.